A furniture retailer's developer, Hugo, wants Claude Tag sessions to call the company's inventory service, which requires a secret on each request.

He adds a credential to a Bundle, a Claude Tag configuration that sessions use, with Create Bundle Credential in Anthropic's beta organization API:

```
POST /v1/organizations/claude_tag/bundles/{bundle_id}/credentials
```

Sessions that use the Bundle can then reach the credential's hosts and paths with any HTTP method, and Claude Tag adds the credential to those requests. Since any method is allowed, the access is not limited to reading, which matters when Hugo chooses the hosts and paths. There is also a limit on where it works: in an Anthropic-hosted environment, this does not apply to Claude's fetch tool or to API requests and Git operations on GitHub.